**Labeling and submitting batch entries in Rust**

Sending several prompts to the Claude Message Batches API from the Rust SDK takes two steps. First, each prompt's `BatchCreateRequestParams` gets a label of your choosing, such as `"request-1"`. Then the labeled entries are submitted together, and the call hands back the new batch. The labeling wrapper is `BatchCreateRequest`, and the submitting method is `create` on the batches handle.

```rust
let requests = [
    BatchCreateRequest::builder().custom_id("request-1").params(hamlet_params).build(),
    BatchCreateRequest::builder().custom_id("request-2").params(macbeth_params).build(),
];
let batches = client.messages().batches();
let batch = batches.create(requests).await?;
```